**Personal location and location-sharing lists on the Zoom Phone Dashboard**

To list users' permission for location sharing on the Zoom Phone Dashboard, an app uses `phone:read:location_sharing_permission:admin` or `phone:read:location_sharing_permission:master`. Listing detectable personal location users takes a different granular OAuth scope, `phone:read:detectable_personal_location`, again with either suffix. The two mappings are set out in the Dashboard table of the granular scopes reference that the partner-built Zoom plugin carries in anthropics/knowledge-work-plugins.